Someone who needs an `aws_sigv4`, `gcp_iap`, `mcp_oauth`, `anthropic_oidc`, `body_param`, `oauth2_authorization_code` or `oauth2_client_credentials` credential on a Claude Tag Bundle manages it in claude.ai. Through the Claude API, a Bundle can be given fixed headers (`bearer`), a username and password (`basic`), a Google Cloud service-account key (`gcp_service_account_key`) or a signed JWT exchange (`oauth2_jwt_bearer`). Those four are the `auth` types that the beta Create Bundle Credential endpoint accepts.